**Members who were deactivated or moved, in Analytics API results**

Someone who moves to another organization can still show up in per-member reports from the Claude for Government Analytics API, a beta API for token usage and estimated cost, but without a name or email address. Both `name` and `email_address` come back as `null` after the move, so `user_id` is the value that still identifies the person. The field that flags such a row is `group.actor.deleted`. It reads `true` for a member who was moved to another organization, and also for a member who was deactivated.